**Q: My notes say the Files API and the Skills API are beta-only in Anthropic's Python library. Is that still right?**

Your notes are out of date. Version 0.124.0 of the Anthropic Python SDK, released on 2026-08-19, marked both the Files API and the Skills API as generally available (GA). The same release added the computer use toolset and the browser use toolset. A follow-up came in version 1.2.0 (2026-08-27): the beta namespaces `client.beta.files` and `client.beta.skills` stopped sending the `files-api-2025-04-14` and `skills-2025-10-02` headers and began returning the same shapes as `client.files` and `client.skills`, with `Beta`-prefixed type names. Raw HTTP requests that still sent those headers kept receiving the beta shapes.